**Q: How big a time commitment is the intro Claude Code course? Do I need to block out a whole weekend?**

No weekend is needed. Claude Code 101, the introductory Claude Code course on Claude Academy, takes 1.5 hours. It is made up of 12 lessons and 1 quiz. In that hour and a half, the course explains what Claude Code is, how this agentic coding tool for the terminal works, and which core workflows help you get real work done with it.